Whatever an agent reads during a run ends up in its transcript. For that reason a company's compliance team will want a say over the storage location, access and retention period of transcripts. The page where experts review runs displays those records too, which means hosting it within the company network, behind single sign-on and with a deployment approval. Anthropic lists these as the approvals an observability platform requires in "Don't let infrastructure slow down your agent build," dated December 14, 2026.